Priya is a front-end engineer at a tutoring company. She was asked to add live lesson highlights to the product, and she assumed Zoom's live-streaming feature for developers would hand her ready-made panels and buttons to drop into a page.

It does not. The `zoom-rtms` skill in the partner-built Zoom plugin for Claude puts this under the heading "Read This First (Critical)": Zoom Realtime Media Streams (RTMS) is primarily a backend media ingestion service. The developer's backend receives and processes the live media, which consists of audio, video, screen share, chat, and transcript data. RTMS is not a frontend UI SDK by itself.

For Priya, the RTMS part of the feature is server work. A backend has to take in the lesson's media and process it, and the screen that tutors see is built separately with frontend frameworks or Zoom Apps.